**Q: Claude Enterprise roles: is coding one permission, or can I pick and choose?**

You can pick and choose. Claude Enterprise custom roles list these as separate capabilities:

- **Claude Code**: access to Claude Code.
- **Fast mode**: access to faster model options for Claude Code.
- **Claude Security**: finding and fixing security vulnerabilities in your code with Claude.

One role might grant Claude Code alone, while another adds Fast mode or Claude Security. Starting fixes in Claude Security has a dependency: users can't do it when the Claude Code cloud sessions capability is off. A custom role can only grant a feature that is enabled at the organization level, and it applies only to members set to "Custom."